Alt text for thousands of stock photos is generated from caption metadata by a PHP batch script on Claude Opus 5. The developer wants plain one-line descriptions with no reasoning step. A colleague suggests also turning the effort up to the top setting for better wording, and she asks whether the two choices fit together.

They fit only up to a point. Claude Opus 5 thinks by default, and the Anthropic PHP SDK turns that off with `thinking: ['type' => 'disabled']`. The model accepts this value at effort `high` or lower. Since `high` is the default effort on Claude Opus 5, the disabled setting works without touching effort at all.

Pairing disabled thinking with effort `xhigh` or `max` on Claude Opus 5 returns a 400. She can keep thinking off at `high` or below, or use `xhigh` or `max` and leave thinking on.